An AI policy may need to define an AI incident, give a reporting route and name a handler, which is the job of Incidents and reporting. The result of breaking the policy, tied to the disciplinary framework, goes under Enforcement. Update frequency, the owner of updates and the way changes are communicated fall to Review cadence and ownership, while terms like GenAI, approved tool, high-risk use, consequential decision and confidential data are defined in the Glossary. These four are items 7 through 10 on the checklist of policy-starter, a skill in the ai-governance-legal plugin of Anthropic's claude-for-legal repository.